**An old tutorial calls `/v1/experimental/generate_prompt`. What became of that endpoint?**

*I'm following a walkthrough that generates a prompt through the Claude API and then turns it into a template.*

That walkthrough depends on the experimental prompt tools APIs, whose retirement Anthropic announced on July 17, 2026. The announcement set the retirement for August 17, 2026, together with the legacy Workbench in the Claude Console, and covered three endpoints for generating, improving, and templatizing prompts:

```
/v1/experimental/generate_prompt
/v1/experimental/improve_prompt
/v1/experimental/templatize_prompt
```

It also stated that requests to these endpoints would return an error after removal. Both steps in your tutorial, the generation and the templatizing, use endpoints on that list, so neither one is something to build on.